**Q: Surely `workflows.predefined_agents` resolves to the newest version of each listed agent? I updated my reviewer agent and assumed the lead agent would follow.**

That assumption doesn't hold in Claude Managed Agents (beta). An agent listed in another agent's `workflows.predefined_agents` stays at its listed version after you update it, and `subagents.predefined_agents` behaves the same way. Calling `agents.update()` on the reviewer gives the reviewer a new version, but the lead agent's list is left as it was.

To move the lead over, update the lead agent itself and send the list again in that update. The reviewer's entry can name the new version or no version. That update also creates a new version of the lead, so change any lead version pinned in your code too.